# Worked example: a pull request review workflow with the Claude Code GitHub Action

A team wants Claude to review pull requests and wants to choose the prompt, model and triggers itself. The workflow below suits that goal. It installs the `code-review` plugin, the same one used by the review workflow that quick setup (`/install-github-app`) provides. A team that prefers automatic reviews with no workflow file to maintain should look at Code Review, a separate product.

```yaml
name: Code Review
on:
  pull_request:
    types: [opened, synchronize, ready_for_review, reopened]
jobs:
  review:
    runs-on: ubuntu-latest
    permissions:
      contents: read
      pull-requests: read
      issues: read
      id-token: write
    steps:
      - uses: actions/checkout@v6
        with:
          fetch-depth: 1
      - uses: anthropics/claude-code-action@v1
        with:
          anthropic_api_key: ${{ secrets.ANTHROPIC_API_KEY }}
          plugin_marketplaces: "https://github.com/anthropics/claude-plugins-official.git"
          plugins: "code-review@claude-plugins-official"
          prompt: "/code-review:code-review --comment ${{ github.repository }}/pull/${{ github.event.pull_request.number }}"
          claude_args: '--allowedTools "mcp__github_inline_comment__create_inline_comment"'
```

The four trigger types start a run when a pull request is opened, updated, marked ready for review or reopened.

Because the skill comes from a plugin, `plugin_marketplaces` and `plugins` install it, and the prompt calls it by its namespaced name, `/code-review:code-review`.

Two pieces decide where the review ends up. The `--comment` flag puts it on the pull request: each issue that Claude finds gets an inline comment, and a review with no findings produces a single summary comment. The `claude_args` line can look redundant, since the skill's `allowed-tools` frontmatter already lists `mcp__github_inline_comment__create_inline_comment`. Leave it in place. The action launches the MCP server for inline comments only if `--allowedTools` in `claude_args` names that tool.